`new SystemMessageParam { Content = "From now on, include type annotations." }` creates a mid-conversation system message in the Anthropic C# SDK. It is an entry in `Messages`, like the user and assistant turns of a Claude API conversation. Its position must be directly after a user message, and it is either the final entry or has an assistant turn after it.

```csharp
messages.Add(new UserMessageParam { Content = "Now review the calling code." });
messages.Add(new SystemMessageParam { Content = "From now on, include type annotations." });
```